Ines runs a small claims-intake agent and logs its token counts. Every step does about the same amount of work, yet each request is larger than the one before it.

That pattern is expected for a tool-using agent with no context compaction. With each tool use, the whole conversation history goes to Claude again, including every earlier tool result, so input grows linearly turn by turn. A Claude Cookbook tutorial from November 24, 2025 measured this on a five-ticket support agent: input rose from 1,537 tokens on turn 1 to 9,475 on turn 37, for 204,416 input tokens in total.

Compaction replaces the history with a summary once a token threshold is passed. In the Anthropic Python SDK (0.74.1 or later), Ines adds `compaction_control={"enabled": True}` to her `client.beta.messages.tool_runner` call. On Opus 4.6, server-side compaction is recommended instead.